A sports trivia app generates its questions with Claude Fable 5.1. The developer wants a round about matches played in August 2026 and assumes that a model released on September 1, 2026 must know about them.

The release date is the wrong date to check. Claude Fable 5.1 has a training data cutoff of June 2026, and its reliable knowledge cutoff is June 2026 as well. The reliable knowledge cutoff is the date through which a model's knowledge is most extensive and reliable. August 2026 lies past both dates, so the developer should not count on Claude Fable 5.1 to recall those matches and can put the results into the prompt as text. Switching to Claude Fable 5.2 would not move the reliable knowledge cutoff, which is also June 2026 for that model.